**Q: The delay before push-to-talk starts in Claude Code is annoying. Any way to start recording instantly?**

There are two. The delay belongs to hold mode, the default for Claude Code voice dictation, which waits for rapid key-repeat events to confirm that `Space` is being held.

The first option is tap mode, which has no warmup: you tap once to start and tap again to send.

```
/voice tap
```

The second option is to rebind the dictation key to a modifier combination such as `meta+k`. Modifier combinations begin recording on the very first keypress, so you keep push-to-talk without the wait.